**Environment, session and first message for an orchestrator team**

`client.beta.environments.create`, `client.beta.sessions.create` and `client.beta.sessions.events.send` are the three Python SDK calls that start a Claude Managed Agents (beta) research run in the Claude Cookbook orchestrator-pattern notebook. The first makes an `anthropic_cloud` environment with unrestricted networking. The second opens a session for the orchestrator agent with a budget. The third delivers the question as a `user.message` event.

```python
# client = anthropic.Anthropic(); orchestrator and QUESTION are defined earlier
BETAS = ["managed-agents-2026-04-01"]

env = client.beta.environments.create(
    name="research-fanout",
    config={"type": "anthropic_cloud", "networking": {"type": "unrestricted"}},
)
session = client.beta.sessions.create(
    agent=orchestrator.id,
    environment_id=env.id,
    budget={"type": "limit", "max_list_cost": {"currency": "USD", "amount": "1000"}},
    betas=BETAS,
)
client.beta.sessions.events.send(
    session.id,
    betas=BETAS,
    events=[{"type": "user.message", "content": [{"type": "text", "text": QUESTION}]}],
)
```